# Decision guide: which metric should autoscale Claude Code self-hosted runners?

Claude Code self-hosted environments (public beta, Team and Enterprise plans) expose Prometheus metrics from the runner, which executes sessions, and from the orchestrator, which starts runners as sessions queue. Four choices determine what feeds a Kubernetes Horizontal Pod Autoscaler (HPA) or a KEDA scaler.

**Do you scale on queue depth or on capacity?**

- For queue depth, use `claude_code_self_hosted_orchestrator_pool_pending_sessions`, the total number of sessions waiting on a runner in the environment.
- For capacity, use the ratio of the runner's `active_sessions` to its `capacity`.

**Is `queue_pending_sessions` an alternative?** It is not the queue-depth input. It belongs to a group of three narrower gauges, all prefixed `claude_code_self_hosted_orchestrator_`:

| Gauge | Counts |
| :- | :- |
| `queue_pending_sessions` | Spawn requests claimable right now |
| `queue_backing_off_sessions` | Spawn requests in retry backoff after a retryable hook failure |
| `queue_circuit_broken_sessions` | Sessions blocked from spawning |

**How do you combine several orchestrator instances?** Take `MAX`. Each instance reports the same environment-wide figure for `pool_pending_sessions`, so `SUM` would multiply it. The same holds for `pool_active_sessions`, the sessions assigned to an alive runner. Also filter each instance on `claude_code_self_hosted_orchestrator_connected == 1`, which keeps a disconnected replica's stale value away from the scaler.

**Is the scaler HPA or KEDA?** The answer matters in a full poll outage, when every replica is disconnected and the filtered query comes back empty.

- HPA keeps the current replica count when the metric is missing.
- KEDA's Prometheus scaler defaults to `ignoreNullValues: "true"`, treats the empty result as zero, and scales in. Set `ignoreNullValues: "false"` on the ScaledObject. A `fallback` replica floor is an optional addition.